**Does `created_at` mean the same thing for both roles?**

*I'm writing field descriptions for our Compliance API chat table and put "time the message began" on `chat_messages[].created_at`. One definition for every row?*

You need two definitions, chosen by the message's `role`. In the `chat_messages` array that Get chat messages returns for a Claude Enterprise chat, a user message's `created_at` is the moment the user sent it. An assistant message's `created_at` is the moment Claude finished generating it, so "began" is wrong for those rows.

As an example, take a user message stamped `2026-04-10T08:09:10Z` followed by an assistant message stamped `2026-04-10T08:09:11Z`. The first value is the send time and the second is the completion time of the reply. The array is sorted by this same field.